**`review.notices.list` and `review.items.retrieve` (Anthropic TypeScript SDK, beta)**

`client.beta.compliance.review.notices.list` sends GET /v1/compliance/review/notices and returns a `BetaComplianceReviewNoticesPageCursor`. `client.beta.compliance.review.items.retrieve` takes an item ID, sends GET /v1/compliance/review/items/{item_id}, and returns a `BetaComplianceReviewItem`. The two methods belong to the beta compliance review namespace, and each accepts a request parameters object, written below as `{ ...params }`.

```ts
client.beta.compliance.review.notices.list({ ...params }) // -> BetaComplianceReviewNoticesPageCursor
client.beta.compliance.review.items.retrieve(itemID, { ...params }) // -> BetaComplianceReviewItem
```